**Why a helper file or `while` loop can't go in a backdrop shader**

Splitting GPU code into several of your own files, calling a function from itself, or looping with `while` are all off limits when a Claude Code mod animates the Code tab backdrop in the Desktop app (v2.1.326 or later). Shader files accept only part of TypeScript. Iterating with `for (const pointer of pointers)` is allowed, as is importing from the module Claude Code provides. To see every rule and every function you may call, fetch the type definitions through the CLI and look for `claude-code/shader`.